Someone looking for a place to begin in the Zoom Meeting SDK macOS API reference can start from a short list of entry pages. In order, they are `annotated.md`, `classes.md`, `files.md`, `hierarchy.md`, the `functions*` pages, the `globals*` pages and `pages.md`. This list appears under "Key API Entry Pages" in the macOS Reference Map, which ships with the partner-built Zoom plugin for Claude in the anthropics/knowledge-work-plugins repository.